At month end, an accountant for a ticketing company finds that the money paid out by the card processor doesn't match what the books show. Sorting it out means looking in one system, then another, then comparing. A single question won't settle it.

The Windsor.ai for Finance plugin for Claude includes `finance-analyst`, described as a "Finance analyst for Windsor.ai." It is meant for multi-step work across Stripe, QuickBooks, PayPal, Xero, Chargebee and Braintree. Reconciling payouts with accounting is one of its named examples, and explaining a change in revenue is another.

The accountant's problem is the first example: payouts from Stripe on one side, QuickBooks records on the other. If the director later asks why revenue dropped in the same month, that question also belongs to `finance-analyst`.